**Does the caption skill in Instagram Posts Skills - Automations.app only suggest hashtags?**

No, hashtags are one part of a wider job. The skill is called `instagram-caption-cta`, and the plugin's marketplace listing says it drafts new Instagram static-feed captions or improves existing ones. It aims for an effective first line, a readable body, a truthful CTA (call to action, the prompt telling readers what to do next), appropriate hashtag suggestions and a matched destination. You can therefore bring it a finished caption that needs work, or ask for one from scratch.